Anthropic's Founder's Playbook includes a Scale-stage exercise for pressure-testing whether a startup's existing systems are ready to grow with the business. The founder uses Claude to map current workflows and asks what happens to each when the founder is unavailable for a week. Workflows that stall still need tighter handoff criteria, escalation paths or exception handling. The playbook says Claude can help analyze those failure points and recommend fixes, so the founder can update or replace Claude Cowork automations as necessary.